Priya runs a candle shop and hires a developer, Tomás, to check how her assistant reaches her design account. He wants the server address, the login method and the permissions involved. Anthropic's small-business plugin, in the repository anthropics/knowledge-work-plugins, includes a skill called canva-creator, and that skill carries a Canva Connect API reference with those details.

The reference gives the base URL as `https://api.canva.com/rest/v1`. Requests authenticate with a Bearer token obtained through OAuth 2.0. It lists five scopes, the named permissions that a token carries:

```
design:content:read
design:content:write
asset:read
asset:write
brandtemplate:content:read
```

The last one, `brandtemplate:content:read`, is marked Enterprise only. If a scope is missing or the tier is wrong, the error code is `PERMISSION_DENIED`, and the advice is to check the tier and have the user reconnect Canva with the correct scopes.